Kwame is training two new sales development reps, and he wants to map each stage of their outbound work, from building a list to reviewing results, to something they can use in Claude.

The Enginy plugin in the Claude marketplace includes six skills, each covering one outbound task. Its listing names them as follows:

- `build-targeted-lead-list` finds prospects by role, industry, location or buying signal.
- `ai-research-builder` researches every company on a list with one question.
- `campaign-angle-finder` compares three ways to approach the same buyer.
- `ai-message-builder` writes a personalized email for each prospect.
- `ai-snippet-builder` personalizes one line across a sequence.
- `campaign-performance-analyzer` finds where a campaign loses prospects.

Kwame arranges them in that order on his training sheet, which follows how his team works. The same plugin also includes a connector, named Enginy, that connects to openapi.enginy.ai.